Farid maintains one script for a holding company with four Claude organizations, and he would rather give it one credential than juggle four.

Centralized management, in beta on Enterprise plans, allows this. A key created in the parent organization console at admin.claude.com works across every organization under the parent, which represents the company. Creating keys there requires at least one Claude Enterprise organization under the parent. As a parent admin, Farid opens the API keys page and follows these steps:

1. Select "Create key".
2. Name the key and select its scopes.
3. Select "Create". A key with `delete:compliance_user_data` asks for confirmation first, because it can permanently delete data in any organization under the parent.
4. Select "Copy key" and store it somewhere safe.

He saves the key right away, since he won't be able to view it again.